The Zoom Video SDK has a strict lifecycle, and violating it causes silent failures, according to the `build-zoom-video-sdk-app` skill in the partner-built Zoom plugin of Anthropic's knowledge-work-plugins repository. The order has five steps: create the client, initialize it, join the session, get the media stream, then start media.

```javascript
const client = ZoomVideo.createClient();
await client.init('en-US', 'Global', options);
await client.join(topic, signature, userName, password);
const stream = client.getMediaStream();
await stream.startVideo();
await stream.startAudio();
```